**`session.status_idle` with `budget_reached`: the surrounding events**

`session.status_idle` with a `stop_reason` of `budget_reached` closes the sequence that a Claude Managed Agents session (beta) emits on reaching its spend cap. The event stream order is:

1. `session.thread_status_idle`, with `stop_reason` `budget_reached`, as each thread pauses.
2. `session.usage`, carrying cumulative usage and list cost.
3. `session.status_idle`, with `stop_reason` `budget_reached`.

The usage event always comes immediately before the last one. Where workflow runs are open, each run not already idle also gets a `workflow_run.status_idle` event.